Mei maintains a web tool that lets field technicians show broken equipment to an engineer over video. She has two questions: how can the page tell whether the technician's own camera really came on, and how can it notice that the picture's size has changed?

Two events in the Zoom Video SDK for Web answer them. `video-capturing-change` fires when the local video capture state changes, and its `state` is `'Started'`, `'Stopped'` or `'Failed'`. `video-dimension-change` fires when the video resolution changes, with `width`, `height` and `type` in the payload. Both belong to the Video category in the event-handling guide of the partner-built Zoom plugin, found in Anthropic's knowledge-work-plugins repository, which logs them this way:

```javascript
client.on('video-capturing-change', (payload) => {
  const { state } = payload;
  console.log('Video capture:', state);
});
client.on('video-dimension-change', (payload) => {
  const { width, height, type } = payload;
  console.log('Video dimension:', width, 'x', height, type);
});
```